**Can someone explain `default_config` versus `configs` in a Managed Agents tool entry? I copied both from a sample without knowing what they do.**

They belong to the `agent_toolset_20260401` entry in the `tools` array of a Claude Managed Agents agent definition. `default_config` holds the toolset's default settings, such as a permission policy. `configs` is an array of settings for individual tools, each identified by `name`. This TypeScript agent sets the `auto` permission policy and switches off two tools:

```ts
const agent = await client.beta.agents.create({
  name: "Test Writer",
  model: "claude-opus-5-6",
  system: "You write unit tests.",
  tools: [{
    type: "agent_toolset_20260401",
    default_config: { permission_policy: { type: "auto" } },
    configs: [
      { name: "web_fetch", enabled: false },
      { name: "web_search", enabled: false },
    ],
  }],
});
```

The two `enabled: false` entries disable `web_fetch` and `web_search`.